Claude Tag's organization restrictions, which stop some Claude organizations from adding to a Bundle through the Claude Tag API (beta, Claude Enterprise only), sort requests by kind. Replacing repositories or plugins is judged by whether the request adds or only removes. Adding or updating a credential or domain entry is always treated as adding, even when it narrows or blocks access. Deleting a credential or domain entry isn't prevented, although an organization that uses a customer-managed encryption key (CMEK) can get a `403`.